A parent organization and the other organizations beneath it don't inherit the Compliance API from a Claude Console organization that has Enterprise Frontier Safeguards (beta). Inside the organization that does have the feature, for example one on Claude Models on Google Cloud (Anthropic managed), activity recording is something your team can't stop on its own, since you can't disable the Compliance API there yourself.